**Q: People talk about remote and local connectors for Claude, and I saw "MCPB" mentioned too. What's the difference?**

Most Claude connectors are remote: they are services that you sign in to, such as ones you add from the Connectors directory. Remote connectors work in claude.ai on the web, the Claude desktop app and the Claude mobile app. A local connector is a desktop extension that runs on your own computer, in the Claude desktop app. MCPB stands for MCP Bundle, which is how such a desktop extension is packaged. To use a local connector, you install it in the desktop app.